Stock certificates are not something Anthropic issues to the general public. Anyone who provides a person with Anthropic stock certificates is therefore very likely engaged in fraud. Scammers regularly attempt fraudulent investment schemes that falsely claim access to prominent private technology companies, and in some cases they issue fake certificates as evidence of the purported investment. Anthropic encourages extreme caution from anyone who receives this type of outreach.